Moving an older codebase onto a current platform is a project that might take years, and Anthropic says such work can go faster when development teams use agentic coding tools to help. Careful oversight and testing are still needed so that business logic is preserved correctly. This use is called legacy system modernization in Anthropic's article "How to scale agentic coding across your engineering organization."